A small North American life sciences company that uses the Claude Platform with AWS as its partner is the subject of one of Anthropic's customer case studies. That company is Benchling, which makes an R&D platform for biotech. Besides the life sciences label, Anthropic also tagged the Benchling case study under the category Beneficial Deployments.